**Which API reports Claude Code usage for a Claude Enterprise organization?**

*We're on Claude Enterprise and our staff sign in to Claude Code with those seats. Is there an API for their activity? A sister company on Team asked the same thing.*

For you, yes: use the Claude Enterprise Analytics API. It reports Claude Code activity for Claude Enterprise organizations, covering the subscription usage that the Claude Code Analytics API leaves out. Note the credential difference: the Enterprise API takes an Analytics API key instead of an Admin API key.

Your sister company can't use it, because the Claude Enterprise Analytics API isn't available on other plans, Team included. They can track subscription usage with the Analytics dashboard in claude.ai or with OpenTelemetry export.